At month end, data engineer Kofi has to produce one cost figure per team. Group logging is already set up on the company's Claude apps gateway (Claude Code v2.1.327 or later on replicas and developers' machines), and he is looking for the numbers.

They are in the gateway's audit log. Each request that counts toward spend has a `spend.metered` event:

```json
{"ts":"2026-11-12T12:42:56.799Z","evt":"spend.metered","request_id":"d4be8cb3-143f-430c-9898-bbe6c7129127","sub":"robin-0001","billing_group":"payments","model":"claude-opus-4-7","input_tokens":100000,"output_tokens":20000,"cache_read_input_tokens":0,"cache_creation_input_tokens":0,"cents":100}
```

Kofi groups the events by `billing_group` and adds up `cents`, which is the gateway's estimate of the cost in US cents. The event above adds 100 cents to `payments`.

The gateway doesn't store these events, so he has to keep them in his own log pipeline to have anything to total later.